**Q: Does the creative-work version of Claude Academy's AI fluency course do anything different with the two loops, or is it the same treatment with artists swapped in?**

AI Fluency for Creative Work on Claude Academy does use the Two Nested Loops differently. The loops come from the 4D Framework: an inner loop of Description and Discernment, and an outer loop of Delegation and Diligence. In this course the inner loop is a way to articulate your own creative practice. The outer loop is then used to make decisions about AI's role in that practice. You can see the first use in the lesson after "The 4D Framework," where you describe what you make, how you make it, and how you work.